If a bootstrap server delivers an Amazon Bedrock base URL whose origin differs from that of `bootstrapUrl`, Claude Desktop on 3P (third-party inference) drops the URL, unless `bootstrapOidc` is set. The same address is free of this check when it comes from the Enterprise Admin Console, an MDM profile or the local configuration file. The behavior is called origin pinning, and it is why the key `inferenceBedrockBaseUrl` carries the label Origin-pinned.